**Keeping recorded Zoom RTMS audio continuous with silence**

A pause of 500 ms or longer between Zoom RTMS audio messages is padded with silence so that the recording plays back continuously; shorter pauses are left alone. The length of the pause is found by comparing each `msg.timestamp` with the previous one stored for that stream in `lastTimestamps`. Dividing by 20 and rounding down gives the frame count, and every frame is a 640-byte buffer, equal to 20 ms of 16kHz mono. The incoming audio is decoded from base64 and written after the padding. The partner-built Zoom plugin (anthropics/knowledge-work-plugins) calls this gap-filled audio recording in its manual WebSocket example.

```javascript
const silentFrames = Math.floor(gap / 20);
const silentFrame = Buffer.alloc(640); // 20ms @ 16kHz mono
```